Every image that an application returns for a `screenshot` call has to be rendered somewhere, and every `left_click` coordinate needs a surface to land on. In a sandbox built for Claude's computer use toolset, `computer_toolset_20260801`, both needs are met by a virtual display rather than a direct view for Claude. It draws the desktop that Claude observes and operates. The component is a virtual X11 display server, and it runs using Xvfb.